**How do I count turns served by the fallback model? Counting `fallback` blocks comes up short.**

*Experienced with the Claude API, new to this beta.*

Count `fallback_message` entries instead, or in addition. In server-side fallback (beta header `server-side-fallback-2026-07-01`), `fallback` blocks give the category of each refusal, but a fallback model can answer a turn in which nothing was refused.

That happens through sticky routing, which sends the turn straight to the fallback model. No model declined on that turn, and the response has no `fallback` block, even though the fallback model wrote the answer.

The `fallback_message` entry is how you identify such a turn. A metric built only on `fallback` blocks will miss every turn that sticky routing handled this way.